For messaging in a Rally recruitment workflow, an assistant has tools whose names refer to messages, study message templates, message campaigns and participant email activity. Their exact identifiers are `draft_message`, `edit_study_message_template`, `cancel_message_campaign` and `get_participant_email_activity`. A research team gets them through Rally's MCP server, the plugin that the Claude marketplace lists as rally-mcp.